**Q: A colleague questioned my Claude API latency results because I didn't list my assumptions. What should I have written down?**

Record the conditions that give the numbers their meaning. State the scope of the work, then which wait you were optimizing and at which percentile, since the typical wait and the slow tail can behave differently. Add the quality bar the changes had to hold and the cost limit they had to stay within. Name the platform. Finally, note where and when the baseline was measured, because latency varies with traffic load and time of day. In a latency report, these items go in a "What was assumed" section, placed after the results and before the breakdown of where the time goes.